The gap between `iat` and `exp` in a Microsoft Entra token presented to the Claude API depends on how the Azure workload obtained it. A gap of as much as 24 hours is typical of tokens on the managed identity path. A randomly chosen window of 60 to 90 minutes is the default on the other path, where an AKS pod using Entra Workload Identity receives a `client_credentials` token.